**I'm writing client-side validation for Managed Agents session overrides. Are there rules where one field's validity depends on another?**

Two clearing rules do, and both return a 400 error. They apply to the `agent_with_overrides` object in Claude Managed Agents (beta) and look at the session's effective configuration, meaning the values left after inheritance and overrides are combined.

First, `tools` cannot be cleared, whether with `null` or an empty array, while effective `skills` is non-empty, because skills need the `read` tool. Second, `mcp_servers` cannot be cleared while effective `tools` still includes an `mcp_toolset` referencing one of the agent's servers.

Checking only the request body will miss cases. A request that never mentions `skills` still inherits them from the agent version, so `"tools": []` can fail for one agent and succeed for another. Your validator needs the referenced version's configuration too.